An Enterprise plan Owner may want no desktop extensions running in Claude Desktop at all. The desktop extension allowlist alone still permits the extensions that were added to it. One further choice turns off installed extensions, allowlisted ones included, and prevents new installs. It sits under the allowlist switch on the Enterprise plan and is named "Block all desktop extensions".